A backend engineer at a logistics startup wrote a nightly job that pulls the organization's user profiles from the Claude API. He knows there are hundreds of them, yet each response contains only 20, and the job makes far more requests than he expected.

Twenty is the default page size of the List User Profiles endpoint, `GET /v1/user_profiles`. The optional `limit` query parameter sets the maximum number of user profiles to return. It accepts values from 1 to 100 and defaults to 20 when omitted. Asking for the largest page looks like this:

```bash
curl "https://api.anthropic.com/v1/user_profiles?limit=100" \
    -H 'anthropic-version: 2026-10-21' \
    -H "Authorization: Bearer $ANTHROPIC_API_KEY"
```

Because 100 is the maximum, his job still has to page through the rest by sending each response's `next_page` cursor as the `page` parameter.